**Two accepted JSON shapes for exported AWS credentials**

Claude Code on Amazon Bedrock reads credentials printed by a command in either a nested or a flat JSON shape. The keys are `AccessKeyId`, `SecretAccessKey`, `SessionToken`, and the optional `Expiration`. In the nested shape they sit inside a `Credentials` object:

```json
{"Credentials": {"AccessKeyId": "value", "SecretAccessKey": "value", "SessionToken": "value", "Expiration": "2026-01-01T00:00:00Z"}}
```

In the flat shape, which `aws configure export-credentials --format process` produces, those keys appear at the top level. These formats apply to the command you configure in the `awsCredentialExport` setting.